**We've got an internal service with no public endpoint at all. Could Claude Tag reach it over PrivateLink, or if we peer our VPC?**

From an Anthropic-hosted environment, it can't. Private networking options such as PrivateLink and VPC peering are not supported, and a service that is only reachable within your private network can't be connected from that environment. Any service Claude Tag calls from there has to accept traffic from the internet. That doesn't mean opening it to everyone: you can restrict it with an IP allowlist that includes Anthropic's published outbound addresses. Keep in mind that those addresses are shared across Anthropic services, so such a rule admits Anthropic's infrastructure as a whole.